Finding wasted ad spend, auditing conversion tracking and writing on-brand ad copy can all be done from Claude, according to the listing of one plugin in the Claude marketplace. The same listing covers platforms such as Google Ads, TikTok Ads and LinkedIn Ads, reached over a Model Context Protocol (MCP) server that Adspirer hosts. The plugin's name is Adspirer Advertising Agent.